**Q: `claude_apps_tagged_request_count` is null for my quarterly pull. What does it measure, and why is it empty?**

A quarter is longer than 31 days, and the field is null for any date range over that length. In List User Activity (`GET /v1/organizations/analytics/users`, a beta Claude API endpoint for Claude Enterprise plans with a `read:analytics` key), it counts the user's requests to Claude models that ran under a tag, across all products. A request in a project counts if the project has a tag. Any other request counts if its chat or session has one. A recent day's count can still grow.

It is also null when tags aren't available to the organization, when rows are grouped, when the request filters by `rbac_group_id` or `project_id`, or when the counts can't be read.